An appeal or related litigation can bring a dispute back after its matter has been closed. In claude-for-legal, Anthropic's repository that contains the litigation-legal plugin, the prescribed response is a new matter, with a reference to the closed one written in `matter.md`, the per-matter file. The old matter is left closed. This guidance comes from the plugin's `matter-close` skill, which names re-opening among the things it does not do.